**`view` on a file in the memory tool**

The Claude API memory tool's `view` command, pointed at a file, should return the header `Here's the content of {path} with line numbers:` and then the numbered lines. In the recommended format your handler counts from 1, right-aligns each number in a field 6 characters wide padded with spaces, and puts a tab between the number and the line's content.

```text
Here's the content of /memories/notes.txt with line numbers:
     1	Hello World
     2	This is line two
```